**Q: Roles are the same everywhere at Anthropic, right? I assumed I could promote someone to `admin` over the API in our Claude Enterprise (claude.ai) organization.**

They aren't the same. The familiar list of `user`, `claude_code_user`, `developer`, `billing` and `admin` describes Claude Console organizations. A Claude Enterprise organization has its own set of organization roles, and the API can assign just two of them: `user` and `managed`. Promoting someone to `admin` is therefore outside what the API can do there.

If one tool manages members for both kinds of organization, keep two separate role lists and restrict the Enterprise list to those two values. The credential differs too: Claude Enterprise calls use a scoped key that the primary owner creates in claude.ai, not an `sk-ant-admin` key.